Some attendees may have no recorded leave time when a Zoom Video SDK session closes, and their minutes still need counting. The Zoom plugin's webhook tracking sample, in anthropics/knowledge-work-plugins, fills the gap with the session's `end_time`, sums everyone's participant-minutes, saves a usage record and removes the session from the active set. All of this happens on `session.ended`, in `handleSessionEnded`, which closes with:

```javascript
usageRecords.push({
  sessionId: object.id,
  sessionName: session.sessionName,
  startTime: session.startTime,
  endTime: endTime,
  totalParticipantMinutes: Math.round(totalMinutes * 100) / 100,
  participantCount: session.participants.size
});

activeSessions.delete(object.id);
```